# Design note: how injected commands fail in Claude Code skills

A skill in Claude Code can inject dynamic context by including a shell command written as `` !`<command>` ``. When such a command fails, Claude Code aborts that skill's invocation. Skill authors can tell from the message whether the command ran.

**The command ran and failed.** The message is `Shell command failed for pattern "..."`, and any skill that injects dynamic context can produce it. The `/security-review` command shows the pattern well. It builds its context by diffing the current branch against `origin/HEAD`, the local ref that records the default branch of the `origin` remote. If the ref is missing, the git command fails and the review ends before starting:

```text
Error: Shell command failed for pattern "!`git diff --name-only origin/HEAD...`": [stderr]
fatal: ambiguous argument 'origin/HEAD...': unknown revision or path not in the working tree.
```

**The command never ran because of permissions.** `Shell command permission check failed for pattern "..."` fires earlier, when the command's permission check didn't allow it.

**The command never ran because bash is missing.** A skill whose frontmatter contains `shell: bash` demands bash. On a machine without it, Claude Code reports ``Skill <name> requires bash (`shell: bash` in frontmatter) but Git Bash was not found``. Installing Git for Windows resolves this, and so does changing the frontmatter to `shell: powershell`.

The first two messages look alike, so check for the words `permission check`, which mark a command that was stopped before it ran.